Timing wrappers surround every Claude call in a fitness-coaching backend written in Go. They print durations to a log, which someone later lines up by hand with traces in the team's observability platform. OpenTelemetry export, launched in beta on October 14, 2026, covers this job: it lets a team trace Messages API requests and Claude Managed Agents sessions in its own observability platform.

Spans, the individual units that make up a trace, can come from two places. The Claude SDK emits them in Python, TypeScript, C#, Go, Java, PHP, and Ruby, so the Go backend is covered on the client side. Spans from the API itself take a separate step: someone adds an OpenTelemetry destination in the Claude Console. A team that wants both views uses the SDK's spans and also configures that destination, keeping in mind that the feature was released as a beta.